**Q: Code review question: can I rename `driver_age` to `age` in the Python `get_quote` function from Anthropic's customer support chatbot and leave the tool definition alone?**

A: Not without breaking the call. The function's parameter names mirror the properties in the tool's `input_schema`: `make`, `model`, `year`, `mileage` and `driver_age`. That match is what lets the app take the arguments Claude returns in `tool_use.input` and unpack them with `get_quote(**func_params)`. Rename a parameter in both places or in neither.

The function body is the part meant to change, because it is only a stub:

```python
import time

def get_quote(make, model, year, mileage, driver_age):
    """Returns the premium per month in USD"""
    time.sleep(1)
    return 100
```

It waits one second and always returns 100, in USD per month. A real version can call an HTTP endpoint or a database to get the quote.